`name`, `description` and `system` are the text fields of an agent in Claude Managed Agents, and each has its own length limit in `agents.create()`. The required `name` is a human-readable label of 1 to 256 characters. The optional `description` describes the agent in up to 2048 characters. The optional `system` field is the system prompt, which defines the agent's behavior, and it may run to 100K characters.